Putting an existing Claude Managed Agents agent to work means opening a session for it in an environment. You can label that session, for example "Code review session", through `title`, and hand it material such as a GitHub repository through `resources`. In Python, both are arguments of the beta method `client.beta.sessions.create`, next to `agent`, `environment_id` and `async_tools`.

```python
import os

session = client.beta.sessions.create(
    agent={"type": "agent", "id": agent.id, "version": agent.version},
    environment_id=environment.id,
    async_tools={"type": "enabled"},
    title="Code review session",
    resources=[{
        "type": "github_repository",
        "url": "https://github.com/owner/repo",
        "mount_path": "/workspace/repo",
        "authorization_token": os.environ["GITHUB_TOKEN"],
        "checkout": {"type": "branch", "name": "main"},
    }],
)
```